Minutes of staring at a spinner is what a user gets when an agent has launched a slow job and Claude can neither reply nor move on until the job ends. On the Claude Messages API, the fix is to respond to the slow call immediately and deliver its actual output once it exists. A supported model such as Claude Opus 5.6 keeps working in between. This pattern is a stable feature called async tools.